# Troubleshooting: MCP tunnel setup must run again on Helm

**Applies to:** Claude Enterprise MCP tunnels installed with Helm, when a step or fix has told you to run setup again. Research preview tunnels are covered only on release 3.0.0 or later. The commands use the install name `mcp-tunnel`; substitute yours if it differs.

**Warning:** Keep the `mcp-tunnel` Secret throughout. It can hold a certificate authority (CA) that is already on the tunnel, and setup keeps that CA.

## Symptom: the first install failed

Inspect the release history:

```bash
helm history mcp-tunnel -n mcp-tunnel
```

If the output shows only a failed revision 1, remove the release:

```bash
helm uninstall mcp-tunnel -n mcp-tunnel
```

The uninstall leaves the `mcp-tunnel` Secret in place. Install the chart again afterward.

## Symptom: an upgrade failed

Don't uninstall. Leave the release installed and run the same `helm upgrade` command once more.

## Any other reason to rerun setup

The release stays installed here too. Apply the change, and if the install uses your own CA, add this flag after `-f values.yaml` so that setup runs:

```bash
--set setup.force=true
```

## When these fixes don't fit

If setup needs a token and has none that is valid, run it with a new setup token instead. With your own server certificate as the certificate option, setup doesn't run at all.

## After setup passes

Go back to the install or procedure that setup interrupted and finish it. If nothing was interrupted, check whether the install should switch to a CA that setup added.